# Questions About Headers and Authentication in Claude Tag Credentials

These answers concern Bundle credentials in the Claude Tag API (beta, Claude Enterprise organizations only). A Bundle credential supplies authentication for the requests that Claude sends to the hosts it lists.

**What happens if Claude puts its own `Authorization` header on a request?**
Claude Tag strips it whenever the request matches a credential of a type that the API manages: `bearer`, `basic`, `gcp_service_account_key` or `oauth2_jwt_bearer`.

**Our service reads a key from a custom header. Does Claude's `Authorization` header survive in that case?**
No. The removal happens even when the matching credential works through some other header.

**Which type sets a custom header?**
The `bearer` type does. Despite its name, it adds whichever permitted HTTP headers you list in `headers`, and each one replaces a header of the same name on Claude's request. Every entry needs a `name` and a secret `value`.

**Is the word `Bearer` added for me?**
It isn't. The `value` is the complete header value, scheme included, and it may not begin or end with a space:

```json
{
  "type": "bearer",
  "headers": [{"name": "Authorization", "value": "Bearer YOUR_TOKEN"}]
}
```

**What if the service uses HTTP Basic authentication?**
Choose `basic` and supply `username` and `password`. Both are required and both count as secret. An empty string is a valid `password`, and some services expect their API key in `username`.

**Where do a type's fields go?**
They belong inside `auth`, at the same level as `type`, as in the JSON above. Setting `auth.type` to the type's name tells the API which kind of credential you are adding.